**What should my approval function return for Claude's browser toolset?**

*New to this. I know I need to write a callback that allows or blocks browser actions, but what goes in and what comes out? Can it wait on a person?*

The `confirm` callable of the browser toolset (beta, Anthropic Python and TypeScript SDKs) receives one `BetaConfirmContext` describing the pending call and answers with a boolean. `True` in Python or `true` in TypeScript runs the call. `False` or `false` refuses it.

A TypeScript callable may be async and return `Promise<boolean>`, so it can await a person's answer. This one refuses script execution and lets other actions run:

```typescript
import type { BetaConfirmContext } from "@anthropic-ai/sdk/helpers/beta/toolsets";

const confirm = async (ctx: BetaConfirmContext): Promise<boolean> => {
  return ctx.member !== "javascript_exec";
};
```